**Pointing a `claude-opus-5-6` agent at GitHub's MCP endpoint**

Connecting an agent on `claude-opus-5-6` to the Model Context Protocol (MCP) server at `https://api.githubcopilot.com/mcp/` takes one Python call in Claude Managed Agents (beta). The string `"github"` appears twice, once as the server's `name` and once as the toolset's `mcp_server_name`, and the two must match. Credentials are left for the session. The method that accepts all of this is `client.beta.agents.create`:

```python
agent = client.beta.agents.create(
    name="GitHub Assistant",
    model="claude-opus-5-6",
    mcp_servers=[
        {"type": "url", "name": "github", "url": "https://api.githubcopilot.com/mcp/"},
    ],
    tools=[
        {"type": "agent_toolset_20260401"},
        {"type": "mcp_toolset", "mcp_server_name": "github"},
    ],
)
```